**An agent in one of our workspaces hammers web search. What knob slows that down, and is there a similar one for batches?**

Each has exactly one settable knob on the Set Workspace Rate Limits endpoint of Claude's Rate Limits API. A group whose `group.type` is `web_search` takes `tool_uses_per_second` only. A `batch` group takes `requests_per_minute` only. A request body for the web search group looks like this:

```json
{ "limits": [{ "type": "tool_uses_per_second", "value": 5 }] }
```

Clearing, done by sending `"value": null`, is more permissive than setting. Any of the settable limiter types can be cleared on any `model_group`, `web_search`, or `batch` group. Clearing `tokens_per_day` on a `batch` group is therefore allowed, even though you couldn't set it there. Clearing a type that has no override changes nothing.